**A spreadsheet is just numbers and formulas. Does it really matter where a file came from before I let Claude work on it?**

It matters a great deal. Use Claude for Excel, the Claude add-in for Excel, only with spreadsheets you trust. A file from an external source can contain hidden instructions, known as prompt injections, aimed at the AI instead of at you. Those instructions can manipulate the add-in into extracting data, modifying records or performing destructive actions. The add-in does ask you to confirm when Claude proposes a risky operation, and you should read those confirmations with care, but the basic rule stays the same: work with trusted workbooks only.